**List Connector Request Requesters (Claude API, beta organization API)**

List Connector Request Requesters is an endpoint in the beta organization API of the Claude API. It takes a GET request whose path carries `directory_connector_id`, the identifier of a single directory connector:

```
GET /v1/organizations/connector_requests/{directory_connector_id}/requesters
```

The response lists the members who asked for that one directory connector. Entries are counted per request, so each request gets its own entry in the list. The order is newest first, which places the most recent request at the top.